The "unlimited" setting for Claude Enterprise spend limits is available to Owners, but it does not make usage free: all consumption is still billed. When a limit is in place and a user on a consumption seat reaches it, that user cannot use Claude or Claude Code. Access returns at the next billing period, or earlier if an admin increases the user's limit.